"Does this advice even apply to us?" asks a tech lead whose team keeps an old PHP application running alongside several dozen small Java services. She has no giant single repository, and she assumes AI tools are weak in her languages.

Her setup fits the definition in Anthropic's May 2026 article "How Claude Code works in large codebases." There, "large codebase" covers monorepos with millions of lines, legacy systems built over decades, dozens of microservices across separate repositories, or any combination of these. The term also includes codebases in languages that teams don't always associate with AI coding tools, such as C, C++, C#, Java and PHP. On her second worry, Anthropic says that Claude Code performs better than most teams expect it to in those cases, particularly as of model releases that were recent when the article appeared.